`export NAME=value`, `declare -x NAME=value`, and `NAME=value` are the assignment forms that Claude Code (v2.1.296 or later) accepts when copying `CLAUDE_ENV_FILE` variables into PowerShell commands. A line holds one assignment, placed at its start, and the value must be one Bash would use exactly as written. It can mix three kinds of text: unquoted text limited to letters, digits, and `_ @ % + = : , . / -`; single-quoted text; and double-quoted text in which any `$`, backtick, or `"` is escaped with a backslash.

```bash
export NODE_ENV=production
declare -x DEBUG_LOG="true"
```